Governed catalog discovery is the function that one plugin in the Claude marketplace says it provides. The platform it does this for is Informatica Intelligent Data Management Cloud. A person who uses that Informatica product and wants catalog discovery within Claude conversations can find the entry among the listings on the Plugins page, claude.com/marketplace/plugins.